Should a run on a teammate's feature branch, or one triggered by a pull request, be able to get an Anthropic access token for the Claude API? If only the protected branch should, the Workload Identity Federation rule needs to check which Git reference the GitHub Actions run came from. Add that check to the `claims` object inside `match`, using the `ref` claim with `main` or the release branch as its value:

```json
"claims": { "ref": "refs/heads/main" }
```